`MerchantBackend.execute_analysis_query` is an analysis method for the merchant agent in Anthropic's commerce-agents repository, relevant to deployments with `enable_analysis` on. It runs in the deployer's own infrastructure and returns an ordinary tool result, which is why it works on every platform. The retail example relies on this query method. It mounts the hosted code execution sandbox only when this variable is set:

```
MERCHANT_ANALYSIS_CODE_EXECUTION=1
```